**User-created skills** is a setting at **Organization settings > Plugins & skills > Policy** in a Claude Team or Enterprise organization. When it's off, members can't upload or create skills, and the plugin options no longer appear in the **Add** menu on their plugins page. Organizations whose settings list **Policy** as its own page use **Members can create plugins** on that page instead. The counterpart for the Claude Code command line is managed settings.